**When context editing triggers and what it removes**

*Does context editing wipe all of my agent's tool results? And at what point does it kick in?*

It doesn't wipe everything. Context editing, a beta feature for shrinking an agent's requests to Claude, acts when a request grows past a token count. You choose that count, or you accept the default of 100,000 tokens. Once a request crosses it, the API takes the oldest tool results and puts a short placeholder note in place of each one, saying that the result was removed. The most recent few results are left as they are, so Claude can still read the latest output from its tools.